Amara has checked the URL three times. The connector is definitely closed to requests, the ID is right, and her Admin API key has the `write:connector_requests` scope. Still, her attempt to reopen requests for a university department returns `404`, as though the address led nowhere.

Her request is missing a header. The Delete Connector Request Block endpoint, `DELETE /v1/organizations/connector_request_blocks/{directory_connector_id}`, removes the block that stops members asking for one directory connector. It is in beta, so every request must include:

```
anthropic-beta: ce-connectors-2026-09-16
```

Without this header, the Claude API answers `404`, exactly as if the endpoint did not exist. Amara adds the line and sends the request again. A `404` can also mean that the connector is not blocked, including when its block was already removed. The endpoint belongs to the Connectors API, which serves Claude Enterprise organizations only.